Before a month of parental leave, a staff engineer named Tomás needs someone who can run his team's vulnerability scanning without him, including adding a new hire and changing how things are set up. In Claude Security, a beta feature of Claude.ai for Claude Enterprise accounts, the Full role is the one that covers this. A member with Full on a Project, the set of repositories being scanned, can manage its findings, its settings, and who has access to it. Tomás opens the Project, clicks Share, and gives his colleague Full. The other two roles would fall short: Triage covers viewing findings, updating their status, and starting fixes, while View is for staying informed.